**Q: Security reviewer here. My understanding is that Claude Duet doesn't see passwords directly. Correct? And what design is it based on?**

Correct. Anthropic states that Claude Duet, its app where Claude works as a proactive agent, never directly sees the user's passwords or sign-in tokens. That property comes from how it handles credentials, which follows the design Anthropic uses for Claude Managed Agents. At a broader level, Claude Duet draws on Anthropic's framework for trustworthy agents, the same framework that guides other agents such as Claude Code and Claude in Chrome. Anthropic presents both as part of the years of security, safety, and privacy work on agents that Claude Duet draws on.